# Self-hosted Claude Managed Agents: what carries over from the hosted service

Claude Managed Agents can run as Anthropic's hosted service or on a server that your organization operates. The second form is called self-hosted Claude Managed Agents, and you request access to it through your Anthropic account team.

The interface carries over. A self-hosted server uses the same routes, the same event stream, and the same error format as the hosted service, so the SDK works with both. That compatibility covers the Managed Agents APIs only. A request to your server for the Messages API, or for any other API outside Managed Agents, returns a `404` error. An application that needs those APIs creates a second SDK client, which calls the Claude API or your inference provider.

The data doesn't carry over. Your server has its own database, which starts empty, and there is no import for resources or past sessions from the hosted service. Agents, skills, vault credentials, and memory stores all have to be created again, and the IDs in your client have to be updated to match.

Some capabilities are present but switched off after installation. Five features each need a server setting:

- MCP servers
- Git repositories
- Web tools
- Environment variable credentials
- The Files API

Set up the ones that your application uses before you create its agents.

The inference provider matters too. Features such as web tools and fast mode depend on which provider your server uses. For web tools, that makes two things to check: the server setting and the provider.